Ingrid consults for two clients and keeps a separate GitHub login for each. Last month she linked GitHub to Claude Code cloud sessions by running `/web-setup` in the Claude Code CLI. Today the second client's repository is missing from the list at claude.ai/code.

A connection made with `/web-setup` uses the token from `gh`, the GitHub CLI, and sessions reach every repository that token can access. The first check is whether her GitHub CLI login can see the repository, which she runs in her shell with the real owner and name filled in:

```bash
gh repo view OWNER/REPO
```

The second check is which account she used. If she has switched `gh` accounts since connecting, she runs `/web-setup` again inside Claude Code.